Sunita is used to letting Claude Code run with all prompts skipped inside a container on her workstation. She opens a cloud session on claude.ai/code for a long dependency upgrade and can't find that choice, and Auto is grayed out too.

Claude Code cloud sessions offer three permission modes, the settings for what Claude may do without asking: Accept edits, Plan, and Auto. Bypass permissions isn't available in them at all.

For a long task, Auto fits, since a classifier model reviews actions in her place. Auto appears in cloud sessions unless the organization turns it off. On claude.ai/code it is grayed out when the selected model doesn't support it. Because Sunita sees it grayed out, she should select a model that supports auto mode. If Auto were absent from the list, her organization's setting would be the thing to ask about.